A team tuning the system prompt of a recipe-suggestion app keeps two averages in a spreadsheet, one for the old prompt and one for the new, and has no agreed way to record how big the gain is or how far to trust it. The hillclimb eval report, which is rendered from a `state.json` file in the hillclimb state schema (v2), has a record for this called `PairedDelta`:

```ts
{
  mean:  number,
  ci_lo: number, ci_hi: number,
  n:     number,
  significant: boolean,
}
```

`mean` is the average, over eval cases, of `variant_mean - ref_mean`, so each recipe request contributes the new prompt's mean score minus the reference prompt's mean score. `ci_lo` and `ci_hi` bound a Wald confidence interval computed over those per-case deltas. The record is stored on a variant under `paired`, keyed by split and then by metric id.